**Q: A teammate insists we send every beta header from turn one, because adding one later invalidates the prompt cache. Is he right?**

Anthropic's measurement says otherwise. On October 21, 2026, it sent a beta header for the first time partway through conversations on the Claude API, which is what a first per-message effort change may involve. All 54 times, that request read everything the preceding request had cached. The test covered Claude Fable 5.1, Claude Opus 5.5, Claude Sonnet 5.5, and Claude Haiku 5.5 with 5,000-token conversations, and every model except Claude Fable 5.1 with 100,000-token conversations, all with one-word replies. A system message sent without any beta header also read the full cache, in 15 of 15 trials.